Two services send the same prompt to the Claude API from two different workspaces, and neither reads what the other cached. The prompt isn't at fault: the split traffic writes and reads separate entries, which lowers the hit rate. The cause is prompt-cache isolation, which is per workspace on the Claude API, Claude Platform on AWS and Microsoft Foundry, and per organization on Amazon Bedrock and Google Cloud. Sharing between organizations never happens.